**Our agent summarizes old turns client-side. Before I pick a fix for Claude Opus 5.5, what do I need to find out about it?**

Find out whether any turns are replayed verbatim after the summary. One harness sends the summary and continues from there, while another sends the summary followed by the last few original turns. Which of these yours does determines the fix recipe that applies. The background is preserved thinking: on Claude Opus 5.5, the Claude API binds every `thinking` block to the `system` prompt, `tools` and messages that came before it, and a client-side summary rewrites those messages. Read the summarizing code and record the answer along with whether the compaction is deliberate. A deliberate edit is replaced by its append-only form, or measured and decided on where no such form exists yet.